**Draft of my first image block for Claude: `{"type": "url", "url": "..."}` placed straight in `content`. Did I get the nesting right?**

You have written the inner layer and skipped the outer one. In the Claude Messages API, each item in a message's `content` list is a content block, and a block that holds a picture declares `"type": "image"`. How the picture is delivered goes one level down, in an object called `source`, which has a `type` of its own: `base64`, `url` or `file`. Your draft is a correct `source` object, so wrap it like this:

```json
{
  "type": "image",
  "source": {
    "type": "url",
    "url": "https://platform.claude.com/docs/images/vision-example.jpg"
  }
}
```

The outer `type` stays `"image"` when you change delivery method, and the inner `type` names the method.